**Three sets of terms to check for an accelerated kit**

Weights, upstream tool and kit code fall under separate terms. The weights are obtained from their providers, on the conditions identified in a kit's `STOCK.md`, since none ship with the kits. The wrapped tool's original licence sits in the kit folder and should be reviewed just as it would be for a direct install. Apache-2.0 covers the kit code. For binder design with the Binder Gauntlet skill, the run notes should also state which builds were used. These terms apply to Anthropic's `uplifting-biomolecular-modeling` release on GitHub.